`GET /v1/organizations/analytics/cost` returns spend grouped by Claude project tag (Enterprise plans) through the beta usage and cost reports. It requires the Analytics API turned on and a key with the `read:analytics` scope.

```
GET /v1/organizations/analytics/cost?starting_at=...&ending_at=...&time_bucket_width=1d&group_by[]=tags.claude_project[cost_code]&limit=1000
anthropic-beta: analytics-usage-cost-2026-08-24
```

Daily buckets cover up to 31 days per call, enough for a full month. Tag filter text travels in the URL, so it may appear in request logs.